**Q: Subtotal: For Shoppers. Can I check which brands are getting my purchase data?**

Yes. Subtotal: For Shoppers is the Claude marketplace plugin that connects Claude to your purchase history from retail accounts linked through Subtotal, and it lets you see two things together: the retail accounts that are linked, and the brands that receive purchases from each one. The view is per account. If you have linked both an Amazon account and a Walmart account, you can see which brands receive purchases from the Amazon account and which receive them from the Walmart account. The same plugin also lets you stop a brand from receiving an account's purchases.